A sales dashboard uses the Claude API to prepare account briefings. Each briefing calls five functions in turn: contacts, open deals, invoices, support tickets and meeting notes. The developer's logs show five back-and-forth exchanges per briefing, each a `tool_use` block (Claude's request to call a tool) followed by a `tool_result` block (the output sent back).

Programmatic tool calling on Claude Platform collapses that sequence. Claude writes a single code block, and Anthropic's code execution sandbox runs it. In place of five `tool_use` and `tool_result` roundtrips, Claude emits one script that calls all five functions from within the sandbox.

The briefing workflow suits this approach because it is a chain of tool calls that can run as a single script. The intermediate results from the five functions also never enter the conversation history.